Claude 3.5 Sonnet, Claude 3 Opus and Claude 3 Haiku were the three models for which developers could first cache reusable context between calls on the Anthropic API. Access came through a public beta rather than a general release. Anthropic made the announcement in an article titled "Prompt caching with Claude", which introduced the prompt caching feature.